# Troubleshooting the Claude Security GitHub Action: questions and answers

**The job fails, and a base URL is set in the environment. Are the two related?**
They can be. When the `model_base_url` input is absent, a base URL in the job's environment or in a Claude Code settings file can fail the job. Check the credential as well: the action accepts a Claude API key in `anthropic_api_key` or the federation inputs (`anthropic_organization_id`, `anthropic_federation_rule_id`, `anthropic_service_account_id`, `anthropic_workspace_id`), but no Claude subscription token.

**Why can the tests not download packages?**
Agents that check a fix may run tests in a sandbox, where downloads and services fail and the home folder is hidden. Install what the tests need in an earlier step, guarded by the action's condition for external branches, and change no tracked file there. In the two-job sample workflow only the second job runs tests, and the condition is `(github.event.pull_request.head.repo.full_name == github.repository || !github.event.pull_request) && github.job != 'claude-security'`.

**No code scanning alerts appear. What is missing?**
Confirm that `permissions` has `security-events: write`, plus `actions: read` in the scheduled workflow. Two steps must follow the action. The first locates `CLAUDE-SECURITY-RESULTS.sarif` using the directory recorded in `$RUNNER_TEMP/claude-security-report-dir`, and the second uploads it with `github/codeql-action/upload-sarif@v4`. Each uses `!cancelled()` so that it runs even after findings fail the job.

**The upload usually works, but one run had no report. Is that a fault?**
It can be deliberate. A code scanning alert can close when a later scan does not report it again, so after some scans whose own records show a gap the action hands those steps no report. The job's log explains why.